**`budget_reached` can follow `requires_action`**

`budget_reached` can arrive late in a Claude Managed Agents (beta) session with async tools. If a call waits on you at the budget, the thread first goes idle with `requires_action`. After your answer, the script continues or the server ends it, and `budget_reached` follows once no script is open. Other stops have no such follow-up: no later idle event has the stop's own reason, a subagent's thread doesn't terminate, and the agent can continue after your answer or message.